**Our promotion gate accepts only `pass`. A reviewer says that's stricter than it has to be. Which results actually clear a build?**

Your reviewer is right. In a Claude Enterprise Plugins API release pipeline, a version can move on to pinning (during setup) or promotion (for a new build) in two cases: `content_scan` is `null`, so there is no scan to check, or the scan is `completed` with an assessment of `pass` or `warn`.

Any other result means the new build is not promoted in that run. The run should not end there, though. Keep the blocked version's ID, follow the procedure for a version that the scan blocks, and still send the request that sets `served_version_id`, using the version you want served even if it is already served.